**Closing a V2 session without calling `close()`**

On TypeScript Agent SDK 0.2.x, a V2 session can shut itself down at the end of the block that declares it, with no explicit close call. The change is in the declaration keyword: `await using` takes the place of `const`.

```typescript
await using session = unstable_v2_createSession({ model: "claude-opus-4-7" });
```

This automatic cleanup depends on TypeScript 5.2 or later. When the compiler is older than that, or the syntax causes compatibility trouble, the fallback is to close the session by hand. Agent SDK 0.3.142 dropped `unstable_v2_createSession` together with the whole V2 session API.